**I've run ad accounts for years and I'm wary of tools that edit them. With AdWhispr's ads-manager, I get to see a change before it goes through, right?**

Yes. The Claude marketplace listing for the AdWhispr Ads & Marketing Agent plugin says that `ads-manager` works "with a preview before anything applies." The item manages and optimizes your own ad accounts from chat, and the listing describes its work in three steps. It reads what is spending and what is converting, it finds "the leak", and it makes "the one change that matters". The preview comes ahead of that change taking effect.